**Q: What does "Level 4" mean for Claude Cowork adoption, and does it change anything for people who join later?**

In Anthropic's guide "Deploying Claude across your organization," Level 4 is "a curated, maintained bundle of skills, subagents, and connectors that defines how a department works with Claude." It is the target for Months 4-6 of a Claude Cowork rollout. It also changes onboarding. A new hire who installs the department's plugin on day one starts at Level 2, working with skills, instead of Level 0, which is chat. The guide says such hires get the encoded workflows before they have had time to develop bad habits, and that the floor for the whole team rises.